**Code review: is a check on the thread's stop reason a safe budget detector?**

*A teammate's pull request marks a Claude Managed Agents job as out of budget whenever `session.thread_status_idle` carries `budget_reached`. It passed our tests. Should I approve it?*

Ask for a change. That thread-level event usually does show `budget_reached` when a thread pauses at the cap, which is why the tests pass. One case breaks the logic: when a thread's final model request finishes its turn and also pushes the cost across the cap, the thread reports `end_turn`. The pull request would treat that as an ordinary completion. The session as a whole still reports `budget_reached` in this case, so the condition belongs on the session-level `stop_reason`, delivered by `session.status_idle`.